**On-call runbook: a failed Claude call from an AWS service**

**Step 1. Establish which AWS product made the call.** "Claude on AWS" can mean two things. Claude Platform on AWS is operated by Anthropic. Amazon Bedrock is partner-operated. For Bedrock, also find out which documentation set applies, since there are two: Claude in Amazon Bedrock (`bedrock-mantle`) and Claude on Amazon Bedrock (`bedrock-runtime`). The remaining steps cover Claude Platform on AWS.

**Step 2. Pull both request IDs from the response headers.** Claude Platform on AWS returns a pair:

| Header | Meaning |
| --- | --- |
| `request-id` | The standard Claude API identifier, globally unique, such as `req_018EeWyXxfu5pfWkrYcMdjWG` |
| `x-amzn-requestid` | An AWS request ID that this platform adds |

Record each value under its own header name so that the two are not confused later.

**Step 3. Compare the request size with the platform limit.** On Claude Platform on AWS, Messages and Token Counting requests may be up to 32 MB. The same figure holds for the other two Anthropic-operated platforms, Microsoft Foundry and Claude Models on Google Cloud (Anthropic managed). The first-party Claude API allows 128 MB on those endpoints, so a payload that was tested against `https://api.anthropic.com` can be too large after a move to AWS. The platform's documentation has the current value.

**Step 4. Escalate with the identifier.** When you contact support about one particular request, include its `request-id` value in the message.